On a cloud environment in Claude Managed Agents, Anthropic runs the prebuilt file and bash tools on the session's container, and your machine should not repeat them. It would, though, if the agent toolset were passed to the SDK helper that executes client-side calls, so never pass it there. The helper should get every custom tool that the client answers. In Python, TypeScript and Go, this helper is called the session tool runner.